How often an AI system errs, and what follows when it does, are things to establish before an impact assessment is written. Three lines of inquiry cover this: the error rate, whether known or estimated, along with the testing performed; the handling of mistakes, meaning whether they get surfaced, logged and corrected; and bias testing, including the demographic groups it was run against. These make up the "Accuracy and failure" intake questions of the `aia-generation` skill in Anthropic's claude-for-legal repository.